One morning a response from Anthropic's beta Safety Cases API (Compliance API) might contain a key or value that your code has never seen. The right handling is to accept it and keep processing, because Anthropic can extend the responses. Additions can show up as extra fields, as unfamiliar entries in a Safety Case's `policy_categories`, as new `enforcement_action` types, or as a Safety Notice, meaning a message from Anthropic, whose `kind.type` is none of `response_requested`, `warning` and `question`.